**What does an allowlist on `web_search` actually do in Managed Agents? Does it keep my query from going out?**

No, the query still reaches the search provider. In Claude Managed Agents (beta), `allowed_domains` on the `web_search` tool governs what comes back. List the sites you want results from, and results are drawn only from those, so choose ones you trust to be accurate.

There is a second effect. Search results contain text taken from pages, so the same list decides which sites' text ends up in front of the agent. Treat it as a filter on incoming results, with no effect on where the query travels.